A developer's event-planning agent, built on Claude Managed Agents, fails in two different ways. In one workspace, starting a session is rejected outright with a 400 error carrying this code:

```
workspace_human_review_disabled
```

In another workspace the request is accepted and the session dies once it runs.

Both symptoms can share a cause. Anthropic Human Review is the review of automated safety monitoring findings by a small team at Anthropic, and a workspace with it turned off may be unable to run sessions. In such a workspace, creating a session or sending one a message usually returns the 400 error above. Some workspaces let the request succeed, and the failure appears only at run time, so a successful create call doesn't prove that sessions work.

The fix is to run the agent in a Claude Platform workspace that has Anthropic Human Review on, which avoids these limits.